# Briefing: Warp's scale and its use of Claude

**Company.** Warp is a North American software startup and a Claude Platform customer. It is building an agentic development environment, meaning a workbench for running, managing and scaling agents. The foundation is an open-source terminal with over 60k GitHub stars.

**Reported figures.** The numbers below come from Anthropic's Warp case study and describe the company at the time it was written.

| Measure | Figure |
|---|---|
| Monthly developers | 800K |
| Share of the Fortune 500 with Warp users | 56% |
| Claude Code sessions run in the terminal to date | 10 million |
| Claude Code sessions each week | Over 400,000 |
| Warp Agent conversations in total | 40 million |
| Share of those conversations' tokens routed to Claude models | 65% |
| Claude tokens processed per day on the platform | 55 billion |

The session counts and the conversation count measure different things. The first pair covers Claude Code running inside Warp's terminal, while the 40 million figure covers Warp Agent, the company's own coding agent. The case study named Ramp, Peloton and Docker among the engineering teams using Warp.

**Model defaults.** Warp's "auto" mode defaults to Claude for coding tasks. Most users who don't manually configure a model end up on Claude Opus, Sonnet or Haiku, depending on how complex the task is. The "auto-genius" mode also defaults to Claude for coding tasks when users want top intelligence. Suraj Gupta, the engineer leading Agent Quality at Warp, said, "Most of our users believe Claude models are at the frontier of coding intelligence and are the right fit for the development tasks at hand."